**Removing a domain from a Claude Tag bundle**

*When I remove a domain from a Claude Tag bundle with the Anthropic TypeScript SDK, I get the normal domain type back, right? I typed my variable as `BetaClaudeTagBundleDomain`.*

Deletion has its own return type, `BetaClaudeTagDeletedBundleDomain`, so change that annotation. The beta method is `delete` in the `bundles.domains` namespace, and it takes the domain's ID first and a params object second. In the example, `client` is the SDK client, `domainID` is the domain to remove, and `params` stands for the request parameters:

```ts
const deleted = await client.beta.organization.claudeTag.bundles.domains.delete(
  domainID,
  { ...params },
);
```

The SDK sends DELETE /v1/organizations/claude_tag/bundles/{bundle_id}/domains/{domain_id}. `BetaClaudeTagBundleDomain` is what `create`, `retrieve` and `update` return.